Copying a Claude Enterprise MCP tunnel removal command unchanged works only when your install matches the defaults. On Docker Compose, your shell must be in that install's deployment directory. On Helm, the commands assume `values.yaml` and the default name, and Argo CD or `kubectl apply` (including Kustomize) borrows the Helm instructions where it has none of its own. If the install was given a different install name, substitute it in every step and command for the default, `mcp-tunnel`, unless a step says otherwise.